While reviewing a replay script, the maintainer of a crossword-construction assistant on Claude Fable 5.2 drafts a to-do list: shorten the answers, and stop the web search tool from firing. He is testing whether resent conversations keep their earlier reasoning, which the Claude API's preserved-thinking check decides by matching each `thinking` block against the conversation that produced it.

Both items are already handled by the Python probe `drop_block_probe.py`. It limits `max_tokens` to 16 by default, because the API settles the verdict before generating any output token, so longer answers would add nothing. It also sets `tool_choice` to `none` on each request that declares tools, which keeps server-side tools and his own tools from being called.

```text
python3 shared/preserved-thinking-migration/drop_block_probe.py captures/ --yes --json probe.json
```

The run is still billed, and the tool definitions must stay in the capture.